Occurrence, completeness, accuracy and cut-off are the four key assertions for revenue in a SOX 404 assessment of internal controls over financial reporting. Accounts receivable has a different and shorter set, made up of existence, valuation (allowance) and rights, so the two account types have no key assertion in common. These pairings come from the table "Relevant Assertions by Account Type" in the `audit-support` skill of Anthropic's finance plugin.